Claude Opus 4.7 marks the dividing line for converting tokens to words on Claude Platform, because the current tokenizer arrived with it. Under that tokenizer, a 1M-token context window such as the one on Claude Mythos 5.2 corresponds to roughly 555k words, or about 2.5M Unicode characters. Models that came before Claude Opus 4.7 fit approximately 750k words into 1M tokens. All of these conversions are approximate.